**A prompting habit that carries over to Skills**

Developers who already put sample inputs and matching outputs into their prompts can do the same inside an Agent Skill, the instructions that Claude reads on Claude Platform when a task makes them relevant. Seeing finished pairs tells Claude more clearly what style and how much detail are wanted than an explanation without samples does. The technique is meant for Skills in which good results rely on such samples, commit message formatting being one case, and it is called the examples pattern.